"It has a verified name in the official directory, so the code must be safe," a freelance web developer tells a client about a server called `io.github.username/server`.

The verified name proves something narrower. The MCP Registry, which is in preview, focuses on two jobs: namespace authentication and metadata hosting. Namespace authentication ties a reverse-DNS server name to a verified GitHub account or domain, so only the legitimate owner can publish under it. Metadata hosting means storing each server's `server.json`, with its name, location and execution instructions. For security scanning of the actual server code, the MCP Registry relies on the broader ecosystem: package registries and downstream aggregators. The developer can tell the client that the server comes from its claimed source, and should look to those other parties for code scanning.